**Our Inference hooks server got `"type": "not_checked"` for a file's Purview labels. What happened?**

Anthropic either didn't read the Microsoft Purview sensitivity labels or started a read that didn't finish. The value appears in `sensitivity_labels` on a file frame, the request your AI security server receives for uploads under file checks (beta, Claude Enterprise only). The `reason` narrows it down:

- `time_limit`: the read ran out of time. Anthropic waits 1 second for labels.
- `failed`: the read failed, Anthropic skipped it, or Anthropic couldn't rely on the answer.
- `not_supported`: this upload route doesn't read labels.
- `null`: none of the other reasons fits.

```json
{
  "type": "not_checked",
  "reason": "time_limit"
}
```

None of these says the file is unlabeled. Problems that lie in the file itself, such as damage, are reported under `unreadable`.